# Earlier Kubernetes object names in self-hosted Claude Managed Agents

Release 0.15.0 of self-hosted Claude Managed Agents, and the releases before it, used the name `cma-onprem` where later releases use `cma-server`. A Kubernetes deployment first installed on one of those releases can keep its original object names through every upgrade by setting this in the server values file:

```yaml
earlierNames: true
```

Documented commands use the later names, so an operator with this setting substitutes the earlier ones.

| Object | Documented name | Name with `earlierNames: true` |
| --- | --- | --- |
| Server's Deployment and Service | `cma-server` | `cma-onprem` |
| Migration Job | `cma-server-migrate` | `cma-onprem-migrate` |
| Each environment's Job | `cma-server-environment-<name>` | `cma-onprem-environment-<name>` |
| Database password Secret | `cma-server-db` | `cma-onprem-db` |
| Inference provider credential Secret | `cma-server-upstream` | `cma-onprem-upstream` |
| Server API key and encryption key Secret | `cma-server-keys` | `cma-onprem-server` |

Most rows swap one prefix for another. The last row is the exception: the earlier Secret ends in `-server`, while the later one ends in `-keys`.

Two names stay as they are regardless of the setting: the `cma-server` namespace and the `cma-server-image` image.

The choice also reaches the sandbox values files. For these earlier installations, any sandbox values file with `egress.mode: gateway` has to name the server's two Services, or `helm upgrade` fails. With `earlierNames: true`, set `egress.gateway.serverService` to `cma-onprem` and `egress.gateway.serverEgressService` to `cma-onprem-egress`. With `earlierNames: false`, the values are `cma-server` and `cma-server-egress`.